**I want my Claude Managed Agents agent to run on a schedule. So my runtime script creates the deployment, opens a session and sends the first message each time, right?**

No: a deployment, the resource that holds the schedule, belongs to one-time setup. With the `ant` CLI, write a deployment file and include it in the same command as the other definitions:

```sh
ant apply agents/<name>.md environments/<name>.yaml deployments/<name>.md
```

With the SDK, call `deployments.create()` with `schedule`, `initial_events` and `async_tools` once the agent and environment IDs exist. Deployments are newer than the rest of Managed Agents, so confirm your CLI or SDK exposes them. Because the kickoff is defined in the deployment, there is nothing to send per run, and your runtime code has no session loop.